**Memory create does not overwrite**

The create endpoint for Claude Managed Agents memory stores, `POST /v1/memory_stores/{memory_store_id}/memories`, adds a memory at a given `path` and does not overwrite an existing one. Memory stores are the beta feature that preserves agent information across sessions. Changing a memory that is already stored is the job of a separate endpoint, `POST /v1/memory_stores/{memory_store_id}/memories/{memory_id}`, which identifies the memory by ID. In Python, these two operations are `client.beta.memory_stores.memories.create()` and `client.beta.memory_stores.memories.update()`.